**I usually reach for `MagicMock` and call the underscore-prefixed method directly. I assume that's fine for a PR to the Anthropic Python SDK?**

It isn't. The CLAUDE.md file of the anthropic-sdk-python repository, which gives context to human and AI contributors, rules out both habits: don't use `MagicMock`, and don't call private methods in tests. Its reason is that "those tests keep passing when the wire behaviour breaks." Wire behaviour means the HTTP request and headers that the SDK actually sends.

The guide's alternative is to exercise the public API, mock HTTP with `respx` or an `httpx2.MockTransport`, and write assertions about the wire request and headers.